**Can we figure out who approves Claude Enterprise limit increases once the first request shows up? And who should decide what?**

Settle it earlier, at the time you set the spend caps. The escalation split is the agreement on which requests an Owner handles and which go to the person who holds the budget. Name the Owner who approves routine requests, and agree on the approval range with the budget owner up front. Anything that would move a group cap or the organization ceiling is the budget owner's call, and it should arrive with your usage story attached. Make sure members know this loop exists, which matters more than the exact split.